Two updates to prompt caching, the Claude API feature for caching and reusing prompt content, arrived in January 2025. The first, on January 10, 2025, optimized its support in the Message Batches API (the API for asynchronous batches of messages) in order to improve cache hit rate. The second, on January 15, 2025, made the feature easier to use: once a developer set a cache breakpoint, the API automatically read from the longest previously cached prefix.